The §512(g)(3) elements, as listed by the takedown skill in Anthropic's claude-for-legal ip-legal plugin, number four, and a DMCA counter-notice must contain every one:

1. The subscriber's physical or electronic signature.
2. Identification of the material removed and its location (the URL) before removal.
3. A statement under penalty of perjury that the subscriber has a good faith belief the material was removed or disabled as a result of mistake or misidentification.
4. The subscriber's name, address and telephone number, together with consent to federal district court jurisdiction and acceptance of service of process.